**Design Note: A Find-and-Replace Tool in an MCP Server**

*Context.* A Model Context Protocol (MCP) server, written with `FastMCP` from version 1 of the MCP Python SDK, keeps document text in a dictionary called `docs`, keyed by document ID. It needs a tool that changes part of a document. In the code, `mcp` is the server instance and `Field` is imported from Pydantic.

```python
@mcp.tool(
    name="edit_document",
    description="Edit a document by replacing a string in the documents content with a new string."
)
def edit_document(
    doc_id: str = Field(description="Id of the document that will be edited"),
    old_str: str = Field(description="The text to replace. Must match exactly, including whitespace."),
    new_str: str = Field(description="The new text to insert in place of the old text.")
):
    if doc_id not in docs:
        raise ValueError(f"Doc with id {doc_id} not found")

    docs[doc_id] = docs[doc_id].replace(old_str, new_str)
```

*Interface.* The name and description of the tool live in the `@mcp.tool` decorator. Its required arguments come from the function signature: `doc_id` picks the document, `old_str` is the text to find, and `new_str` is the replacement.

*Exact matching.* The edit is a plain string replacement. The description of `old_str` states for Claude that the text must match exactly, whitespace included.

*Validation.* All three parameters are hinted as `str`, and the SDK uses type hints to validate automatically. The function body checks something a type cannot express, which is whether the document exists.

*Errors.* An unknown ID raises a standard `ValueError`. The SDK's error handling integrates with Python exceptions, so the tool reports the problem the way any Python function would.

*Registration.* The design has no list of tools to maintain, because applying the decorator registers `edit_document` on the server.